**Case study: how accounting rules shape an agent benchmark**

A benchmark needs one rule for what counts as cost and another for what counts as failure. Anthropic's coding measurement on Claude Managed Agents shows how much each rule moves a result. It compared Claude Opus 5.5 alone at `medium` effort with the same model delegating to Claude Haiku 5.5 subagents under a delegation prompt.

**The cost rule.** Costs were tokens at list prices with 5-minute prompt caching, and long context pricing was applied to each request by its own prompt length. Session runtime was excluded. Thinking stayed at its default, on, with the model choosing when to use it. All agents worked through a custom shell and a custom file editor in a per-attempt sandbox instead of the built-in tools, and an extra safety check on those calls was left out of the totals. The reported saving is 32%; with the check included it is 27% (25% to 30%).

**The failure rule.** Attempts stopped by a safety check, or in which the platform's safeguard refused a turn, were failures. So were voided attempts, where the evaluation could not confirm its safety checks saw every step. Voiding affected subagent configurations only, 72 of 2,010 attempts with the prompt, and one run held 57 of those. Reaching the three-hour limit failed a subagent attempt, while one solo `medium` attempt cut there was omitted.

| Treatment | Points fewer passed with subagents and prompt |
| --- | --- |
| As reported | 4.2 (1.3 to 7.1) |
| That configuration's part of the affected run repeated | 3.6 (1.0 to 6.3) |
| Safety-stopped and voided attempts dropped on both sides | 1.7 (4.4 fewer to 1.1 more) |

The evaluation's rules explain part of the loss, though not all of it.